**Q: What actually happens server-side when I run `quickdesign spy add`? I like to know what a command does before I run it.**

The command registers a new brand in Spy Brands, the competitor ad library of the QuickDesign CLI. QuickDesign's backend, called the BFF, first resolves your input to a numeric Facebook page ID and checks for a duplicate by `facebook_page_id`. It then fetches the canonical page name from a 1-ad probe, picks a category and generates a kebab-case slug. The brand row is inserted with `idx=9999` for the newest-first sort, after which the BFF scrapes the brand's initial ads. The response has this shape, along with an initial `ad_count`:

```
{ success, data: brandRow, suggestedCategory }
```